`running` and `idle` are two values of a session's `status` in Claude Managed Agents (beta), a field that aggregates all agent activity. A single `running` thread is enough to make the whole session `running`. So can a workflow run in progress, even at a moment when none of its threads is working. The session is `idle` when no thread is working and a thread is waiting on your client.